A parser for Claude Enterprise's legacy cost report has five top-level fields to handle. Time buckets arrive in `data`, the refresh timestamp in `data_refreshed_at`, pagination state in `has_more` and `next_page`, and the organization's ID in `organization_id`. That response shape belongs to `GET /v1/organizations/analytics/cost_report`, where sending the `anthropic-version` header is optional. Callers need a Claude Enterprise plan and a key scoped `read:analytics`. New integrations should use `GET /v1/organizations/analytics/cost` in the Usage and Cost Analytics API instead.